# Troubleshooting: Claude Code asks for a login although you already signed in

**Symptom.** You ran `claude auth login` in your shell before your first Claude Code session, or you rebuilt a dev container that stores your credentials in a volume. Either of these can let first-launch setup skip the login prompt, yet the prompt appears.

Check for causes such as the following four.

**Cause 1: the version is old.** Before v2.1.290, setup displayed the login prompt regardless of whether you were signed in.
*Fix:* update Claude Code so that the prompt can be skipped.

**Cause 2: the sign-in expired.** Your earlier sign-in is no longer valid, and Claude Code is unable to refresh it.
*Fix:* log in again at the prompt.

**Cause 3: logins are restricted to an organization.** An administrator set `forceLoginOrgUUID` in managed settings to require logins from specific organizations. Seeing the prompt doesn't mean that your account is the wrong one, because it appears whether or not you belong to a required organization.
*Fix:* log in with an account in one of those organizations. If you have no such account, ask your administrator to add you.

**Cause 4: a different login method is required.** A settings file contains `forceLoginMethod`, and your existing sign-in is not the kind that it demands.

| Value | What doesn't count as an existing sign-in |
|---|---|
| `"claudeai"` | An API key from an earlier Claude Console login |
| `"console"` | A claude.ai account |

*Fix:* log in with the kind of account that the setting names.